**In /math-proof:siege, how carefully does the "missing statement" have to be worded, and can the judge restrict it to an easier range?**

The missing statement, the one unproved claim that would complete the proof chain from round ESC_ROUND on, must be self-contained. The math-proof plugin's `siege` skill requires every quantifier, every object defined, and every hypothesis of the problem that the statement may use. A statement stripped of a needed hypothesis becomes false, and its refutation then discredits a sound line of attack. Restrictions of its own, to some objects or part of the parameter range, are allowed only if the chain cites PROVED ledger entries settling everything outside them. Otherwise it is a special case, not the missing statement.